A company's lease-review service crashes at startup with import errors right after its maintainer installs version 1.x of the `anthropic` Python SDK. The failing lines pull in type names for PDF input and network configuration that worked under 0.x.

Several exports were renamed or removed in 1.x. The names to look for include `BetaBase64PDFBlockParam`, `READ_MAX_BYTES`, `ProxiesTypes` and `Transport` imported from `anthropic`, along with `AsyncTransport` and `ProxiesDict` imported from `anthropic._types`.

```bash
rg -n -F -e BetaBase64PDFBlockParam -e READ_MAX_BYTES -e ProxiesTypes \
  -e Transport -e AsyncTransport -e ProxiesDict src/
```

Where a name comes from decides whether it counts. A `Transport` class that the service defines itself is an unrelated use of the same word and needs no change. For the real hits, the SDK repository's authoritative change list is the reference, and `pyright` or `mypy` serves as a cross-check.